**A new hire finds nothing remembered**

Samuel manages operations at a logistics firm and administers its Claude Team plan. A new dispatcher tells him that Claude remembers things about her on her personal Pro account but not on the company one. She asks whether something is broken.

The difference comes from the plan. On Claude's Team and Enterprise plans, the Memory feature depends on two separate steps. First, admins control the availability of memory in Organization settings. Second, memory is off for individual users until they turn it on. Free, Pro, Max, and Ultra work differently, since memory is on by default there, which explains her personal account. Samuel checks Organization settings to see whether memory is available for the company. Even when it is, the dispatcher's memory remains off until she turns it on herself.